A dental group's contractor, Marcus, is syncing data from the offices' Zoom phone system into practice software. He sized his job with the numbers he knew from Zoom's main REST API, and the calls are being rejected sooner than he expected.

The Zoom Phone API has its own table in the rate limiting guide of the Zoom plugin, found in Anthropic's knowledge-work-plugins repository. On Pro, it allows Light requests at 20/sec, Medium at 10/sec, Heavy at 5/sec and Resource-Intensive at 5/min. On Business+, which covers Business, Education, Enterprise and Partners accounts, it allows Light at 40/sec, Medium at 20/sec, Heavy at 10/sec and Resource-Intensive at 10/min.

Heavy and Resource-Intensive requests also share one daily limit, 15,000 on Pro and 30,000 on Business+. Marcus should pace his sync to the Phone figures for the group's plan and count those two categories together.